`user`, `developer`, `billing`, `admin` and `claude_code_user` are the role names that a Console or API organization can use to narrow its list of invites in the Claude API. For example, `claude_code_user` selects the invites that carry that role. Other organization types differ: Claude Enterprise accepts another set. These five names are passed in the `roles[]` query parameter of `GET /v1/organizations/invites`, the List Invites endpoint.

```
?roles[]=claude_code_user
```